`includeCoAuthoredBy` is a Boolean Claude Code setting, valid in any settings file and `true` by default. It has been deprecated since v2.0.62, when `attribution` replaced it, so new configurations should set `attribution`. Claude Code still honors a value of `false`, which omits both the commit trailer and the pull request attribution text. That stops once `attribution` sets `commit` or `pr`, in which case the `attribution` rules apply.

```json
{
  "includeCoAuthoredBy": false
}
```